An infrastructure engineer grants his deployment agent broad access to an API, adds an exception that blocks one dangerous endpoint, and finds that the policy check ignores the exception.

In the openshell-policy quickstart (anthropics/claude-quickstarts), deny rules belong only in the ceiling, the signed maximum of an agent's network access. The `agentpolicy` tool drops `deny_rules` in a proposal or a starting grant before proving it against the ceiling. The NVIDIA OpenShell 0.1.2 prover would subtract them, including one with no path, which OpenShell does not enforce. His grant therefore has to fit the ceiling on its allows alone, so he needs narrower allows.

If he puts the deny rule in the ceiling, it needs both a method and a path. Every proof against a ceiling that has a deny rule without both fails.